**Self-check exercises on prompting Claude Fable 5.1 for long sessions**

These exercises cover three recommended prompts for Claude Fable 5.1: the autonomy block and the "Delivering work" block (system prompt additions against ending a turn early), and the summarization instruction for client-side compaction, where your code replaces a long conversation with a summary.

**1. An agent writes, "The session is long, so here is my plan for the rest." Does the autonomy block allow this?**
No. Length of context or session isn't grounds for stopping. A final paragraph that is a plan, analysis, question, list of next steps, or promise means the work should be done with tool calls, retries and information gathering included. A turn ends on completion or when blocked on input only the user has.

**2. A log line resembles a familiar crash. May the agent restart the service?**
Only after checking that the evidence supports that specific action, which also applies to deletes and config edits. "A signal that pattern-matches to a known failure may have a different cause."

**3. One of four parts can't be done. What does "Delivering work" require?**
The other three are finished fully, with an exact statement of what was left out and why. For a mid-task question, independent work comes first, followed by a stated assumption, or by the question itself at the end of that progress when a wrong guess would be unsafe or ruin the work.

**4. Which summary content must be exact?**
Two of the six items: anything asked for, decided, agreed, ruled out, or established as a preference, constraint, or boundary; and names, numbers, dates, exact wording, links, or references.

**5. What may be shortened?**
The model's reasoning and explanations can be reduced to their conclusions or products if no required item is lost, while the user's words are kept closely. "Be complete on these even at the cost of length; keep everything else concise."